**Q: At my company the engineers seem to get a lot out of AI, while the rest of us just type questions into a chat box. Does Anthropic see that same split?**

It does. The foreword of "Deploying Claude across your organization," Anthropic's guide to deploying Claude Cowork, describes that situation closely. It says AI has been on every board agenda for two years, and that while a company's engineers are power users, most of the organization still uses AI like a chatbot. The foreword spells out the chatbot pattern as "ask a question, get an answer, go do the work yourself." It contrasts this with employees who embed AI into how work actually gets done and receive finished work back.